An engineer at a video-captioning service runs agents on Kubernetes and needs to return to the version from before the last upgrade. His shortcut is to point the old version at the configuration the cluster uses today.

With self-hosted Claude Managed Agents, the old server can't start if it's given a setting from a later release. A rollback therefore goes back to the files the server had before the upgrade. On Kubernetes, that takes two steps:

1. Copy the new release's values files somewhere safe. Repeating the upgrade overwrites them.
2. Place the old server values file, along with every old sandbox values file, in the top directory of the old release's archive.

These old files are a starting point. He still has to repeat certain later changes in them, such as removed access and replaced credentials.